**Finding out who created a Bedrock memory store**

Who made a given Amazon Bedrock memory store (a named container for agent memories)? The Anthropic Terraform provider, in public beta, answers with four nested attributes: `iam_user_actor` for an IAM user, `person_actor` for a person, `role_actor` for an IAM role and `root_user_actor` for the root user. All four sit under `created_by` in the `anthropic_beta_bedrock_memory_store` data source. A null value there means that no creator was recorded for the store.